An organization that would rather receive an invoice for its Claude API usage than pay by credit card has that possibility as an enterprise customer. Standard accounts are served by major credit cards, while enterprise customers can make arrangements for invoicing or for another payment method that goes beyond cards.